**Seeing which versions a skill has, in Go**

To find out what versions exist for a given skill, a caller needs the skill's ID and a GET request to /v1/skills/{skill_id}/versions. With the Anthropic Go SDK (anthropic-sdk-go), the answer arrives as a `*pagination.PageCursor[anthropic.SkillVersion]`, the SDK's `PageCursor` pagination type holding `anthropic.SkillVersion` items. The request's parameter type is `anthropic.SkillVersionListParams`, and the method that performs the listing is `client.Skills.Versions.List`.

```go
// Signature
client.Skills.Versions.List(ctx context.Context, skillID string, params anthropic.SkillVersionListParams) (*pagination.PageCursor[anthropic.SkillVersion], error)
```